**Q: I'm new to the Zoom plugin for Claude. Does it have anything that tells me which permission goes with which Zoom API?**

Yes. The Zoom plugin, kept under `partner-built/zoom-plugin` in Anthropic's knowledge-work-plugins GitHub repository, includes the reference file `skills/oauth/references/classic-scopes.md`. It lists Zoom's classic OAuth scopes, the named permissions an app is granted, each with a short description and, for most, the APIs associated with it. The file credits Zoom's own documentation at https://developers.zoom.us/docs/integrations/oauth-scopes/ as its origin. Scopes are grouped by product area. The Zoom Events group, for example, has scopes for exhibitors, files, hubs, registrants, reports, sessions, speakers and ticket types, among others.